**Getting a typed result from a message thread turn**

To receive Claude's reply as your own type through the SDK helper for message threads (Claude API beta; later turns upload only new messages), name the type at creation and look where your language puts the result. A Ruby reply exposes `reply.parsed_output` once `thread(...)` has received `output_config: {format: MyModel}`. PHP text blocks gain `parsed` from `send()` if `outputConfig` names a model class. In Go, the struct pointed to by `Params.OutputConfig.Format.Schema` is filled by `Send`. Java combines `thread(...)` with `outputConfig(MyClass.class)`, and C# supplies the type to `client.Beta.Messages.Thread<T>(...)`.